`Anthropic\GoogleCloud\Client` in PHP and `Anthropic::GoogleCloudClient` in Ruby are the beta SDK clients for Claude Models on Google Cloud (Anthropic managed), the Anthropic-operated Claude API reached through a Google Cloud project. PHP installs with `composer require anthropic-ai/sdk google/auth`, and Ruby installs with `gem install anthropic googleauth`.

```php
use Anthropic\GoogleCloud\Client;

$client = new Client();
```

```ruby
client = Anthropic::GoogleCloudClient.new
```